**I added a value to `ANTHROPIC_BETAS` and every request now gets a 400 from our gateway. Doesn't Claude Code automatically drop any beta that gets rejected?**

Not every one. Claude Code's retry without a rejected `anthropic-beta` value has gaps. If the value you set through `ANTHROPIC_BETAS` is one Claude Code doesn't recognize, it stays on each request, so the `400` keeps coming back until you remove that entry yourself.

Another gap concerns values that have a dedicated retry, such as those for the advisor tool or MCP tool search. For those, the gateway sees that capability's own retry rather than the general retry by name. In your case, delete the entry from `ANTHROPIC_BETAS`.